Priya builds a hobby game in the evenings with Claude Code, signed in through her Claude Pro account. She wondered whether her coding sessions were treated differently from her ordinary chats when it comes to improving Claude.

Anthropic's Privacy Policy addressed this in the changes announced for September 28, 2025, whose effective date later moved to October 8, 2025. They stated that Anthropic may use chats and coding sessions to improve Claude for users of its consumer products, if the user chooses to allow it. The consumer products named were Claude Free, Pro and Max, along with Claude Code when used with these accounts. Priya's Claude Code sessions on a Pro account therefore fall under the same statement as her chats, and the use depends on her choosing to allow it.